The backend team at Amara's company runs its own REST-style server that expects a bearer token and one extra header on requests. She has to connect a Claude Code plugin to it.

Her case matches the HTTP type of Model Context Protocol (MCP) server in the plugin-dev toolkit's mcp-integration skill, which connects to RESTful MCP servers with token authentication. The entry has `"type": "http"`, a `url` and `headers`:

```json
{
  "api-service": {
    "type": "http",
    "url": "https://api.example.com/mcp",
    "headers": {
      "Authorization": "Bearer ${API_TOKEN}",
      "X-Custom-Header": "value"
    }
  }
}
```

The `Authorization` header carries the token through the `${API_TOKEN}` variable, and custom headers sit next to it, so Amara's extra header takes the place of `X-Custom-Header`. The skill lists four use cases for this type: REST API-based MCP servers, token-based authentication, custom API backends and stateless interactions.